Interns at a museum's audio-guide project were meant to look without touching. Their IAM role on Claude Platform on AWS denies `aws-external-anthropic:Create*`, `Update*` and `Delete*` on top of a broad allow. Even so, one intern dropped a workspace from a telemetry export while experimenting.

The export target is a telemetry destination, and a policy with those three wildcard denials still allows adding and removing workspaces on it. Blocking every write route under `/v1/organizations/telemetry_destinations` takes six named actions:

```json
{
  "Effect": "Deny",
  "Action": [
    "aws-external-anthropic:CreateAccountTelemetryDestination",
    "aws-external-anthropic:UpdateAccountTelemetryDestination",
    "aws-external-anthropic:DeleteAccountTelemetryDestination",
    "aws-external-anthropic:TestAccountTelemetryDestination",
    "aws-external-anthropic:AddTelemetryDestinationWorkspace",
    "aws-external-anthropic:RemoveTelemetryDestinationWorkspace"
  ],
  "Resource": "*"
}
```

The add, remove and test actions begin with verbs that none of the three wildcards match, so the project lead names them one by one in the interns' deny statement.